**Planning a delta-merging class for Claude streams**

*Veteran engineer, before writing code:* I've sketched a small PHP class that concatenates text deltas, buffers tool JSON and tracks usage. Anything I should know before building it on the Anthropic PHP SDK?

*Answer:* You can skip the project, because the SDK ships that class. `MessageAccumulator`, in `Anthropic\Lib\Streaming`, takes each event and produces the complete message, with the stop reason, usage and parsed tool input.

```php
$accumulator = MessageAccumulator::forMessages();
foreach ($stream as $event) {
    $accumulator->accumulate($event);
}
if (!$accumulator->isComplete()) {
    throw new RuntimeException('The stream ended early');
}
$message = $accumulator->message();
```

What remains your job is validation: tool input that wasn't valid JSON comes back empty, so check it before running the tool.